**Comparative fault / contributory negligence template (claim-chart skill)**

The comparative fault / contributory negligence entry in the claim-chart skill's element templates, in Anthropic's claude-for-legal repository, is marked jurisdiction-dependent. Its baseline elements are the plaintiff's own negligent conduct, proximate cause of the plaintiff's own injury, and, in comparative regimes, apportionment of fault. The caveat names three regimes: pure comparative, modified comparative (50% or 51% bar), and pure contributory. It lists Alabama, Maryland, North Carolina, Virginia and D.C. as pure contributory jurisdictions, where the defense is a complete bar. The jurisdiction's regime determines the effect.